**Updating `claude-for-msft-365-install`**

`claude plugin update` brings the `claude-for-msft-365-install` plugin up to date. This plugin deploys the Claude for M365 Office add-ins through third-party platforms, and it should be current before each deployment. Run `claude plugin list` to see the installed version, compare it with the latest published version, and update when yours is older:

```bash
claude plugin list
claude plugin update claude-for-msft-365-install@claude-for-financial-services
```